Test time compute, in Boris Cherny's mental model, runs along a scale from low to medium, high, extra high and max. Each setting marks the maximum amount of thinking the model can use; the model won't always use that much. Cherny, who created Claude Code at Anthropic, explained on the Ramp episode of Office Hours that he sees dynamic workflows, where Claude orchestrates subagents, as the next level and another, new form of test time compute.